Picture Claude Sonnet 5.5 editing a command-line script and then confirming only that the syntax is valid. That wouldn't be enough, and neither would a test command that never got started. Running the changed command itself would be, as would the project's build, type-checker, or tests. These are the standards for code that can be run, built, or type-checked, set by the verification paragraph suggested for Claude Sonnet 5.5's system prompt on coding tasks.